**Projects in Claude Enterprise and BAA coverage**

Projects in Claude Enterprise are eligible under Anthropic's Business Associate Agreement (BAA), but the eligibility applies to projects in chat only. Projects in other products are not covered, and this holds even if members can access them in the organization. Like other Claude Enterprise features, projects in chat gain coverage only after the Primary Owner activates HIPAA compliance under "Data and privacy" in the organization settings and accepts the BAA.